The option to select fewer agents gives an administrator of self-hosted Claude Managed Agents a way to bring down risk detection spend. Reviews call Claude Haiku 5.5 through the server's inference provider, so shrinking the group of agents under review reduces the calls that get billed. A second control works alongside it: checks stop at a daily limit of $2,000 USD at list prices.